A production editor receives a draft stock report and wants a quick way to tell whether its two number-heavy chapters came out thin. She needs targets to count against.

Task 5 (Report Assembly) of the initiating-coverage skill, found in the equity-research plugin of Anthropic's financial-services repository, states an expected result for each of these phases.

Phase C, Financial Analysis, should complete pages 18-30: about 13 pages, 5-7K words, 7-8 charts and 6-8 tables.

Phase D, Valuation Analysis, should complete pages 31-40: about 10 pages, 3-4K words, 5-6 charts and 4-5 tables.

Both sit inside a DOCX report specified at 30-50 pages, 10,000-15,000 words, 25-35 charts and 12-20 tables. A financial chapter with three tables would therefore fall short of the Phase C target.